**Why an archived credential's secret may still be recoverable**

After you archive or delete a vault credential on a self-hosted Claude Managed Agents server, its secret might still be retrievable. One cause sits outside the server: certain secret managers hold on to what was deleted. Recovery stays possible up to the end of the recovery period in two such products, Azure Key Vault and AWS Secrets Manager.